"AI Fluency for nonprofits" is a Claude Academy resource that builds practical AI collaboration skills for nonprofit work. It does this with the 4D Framework, whose four parts are Delegation, Description, Discernment and Diligence. The resource belongs to the Claude for nonprofits collection, where it is one of three items under the heading "Start here".